**Letting the terminal select, just this once**

A front-end developer likes clicking around in Claude Code's fullscreen rendering (a research preview), but now and then she wants her terminal's own highlight and `Cmd+C`. Holding one key during the click and drag makes the terminal handle the selection itself instead of passing it to Claude Code:

- Terminal.app: `Fn`
- iTerm2: `Option`
- VS Code, Cursor and Devin Desktop: `Shift`, or `Option` on macOS with the `terminal.integrated.macOptionClickForcesSelection` setting enabled
- Most other terminals: `Shift`

She doesn't have to memorize the list, since Claude Code shows the correct key in its on-screen hint. Over SSH or inside tmux it can't always detect which terminal she is connecting from, and the hint then lists the candidate keys.